A city tourism office is building a chatbot that should tell visitors about this week's festivals. Its developer assumes that live internet lookups need a special sign-up, and the office manager worries that answers will come from random blogs instead of official event sites.

Claude's web search tool gives Claude access to current web content, and it is already enabled for an organization unless an administrator has disabled it. The switch is in the Claude Console at platform.claude.com/settings/capabilities. On the same page, an administrator can restrict which domains web search covers, which addresses the manager's worry.

If nobody has turned the tool off, the developer can begin by adding it to the `tools` of a Messages API request:

```json
{"type": "web_search_20250305", "name": "web_search"}
```